Permanent loss of idle sessions is what an admin of Claude Desktop on a third-party cloud risks by taking no action before 12 pm PT on December 17, 2026. Anthropic's November 3, 2026 deprecation notice says such sessions "are deleted for good" once that time passes. The warning applies to admins who use the setting that had been keeping those sessions, `sessionRetentionHold`, known by name as Suspend session deletion.